**Code review: a shell snippet for stopping background agent work**

A teammate submitted this snippet for a Docker Compose deployment of self-hosted Claude Managed Agents, with the description "pauses the workflow and keeps the agent from restarting it." It targets a workflow run, the background execution of an agent-written script under dynamic workflows (beta).

```bash
docker compose exec cma-server sh -ec '
  exec "/opt/cma-server/bin/linux_amd64/cma-server" sched -config /etc/cma-server/config.yaml end-run <session-id> --all'
```

**1. The platform is hard-coded.** Derive it from `uname -m`, where `x86_64` maps to `linux_amd64` and `aarch64` maps to `linux_arm64`.

**2. State the working directory.** The command runs from the directory containing `docker-compose.yml`.

**3. List before ending.** `runs` shows the open runs, which is where the session and run IDs come from:

```bash
docker compose exec cma-server sh -ec '
  case "$(uname -m)" in x86_64) plat=linux_amd64 ;; aarch64) plat=linux_arm64 ;; esac
  exec "/opt/cma-server/bin/$plat/cma-server" sched -config /etc/cma-server/config.yaml runs'
```

**4. `--all` may be wider than intended.** `end-run <session-id> --all` ends all of the session's runs. For just one, put `end-run <session-id> <run-id>` in place of `runs`.

**5. "Pauses" is wrong.** A run that has been ended cannot be resumed, and the description should warn the reader of that.

**6. The restart claim is also wrong.** After `end-run`, the session's agent is still able to launch a new run. To prevent it, save whichever files are needed and then archive the session. Please add that as a step, with saving listed before archiving.